**Q: I'm moving a workload from the Messages API to Claude Managed Agents. I assume effort is configured the same way, and that leaving it out gives me the same default as before?**

Neither assumption is safe. The Messages API takes effort (the control for how many tokens Claude spends responding) as `output_config.effort` on the request. Managed Agents puts it elsewhere: you set `effort` on the agent's model object, or in a session's model override. If you supply no value in Managed Agents, a default level is still applied, but for some models that level is not the one the Messages API uses. To run at a particular level after the move, state it explicitly in one of those two places.